**`permissions.deny` and `allowedMcpServers` under group policies**

`permissions.deny` and similar lists add together when both the organization and a group's policy set them in the Enterprise Admin Console's **Claude Code** JSON. As a result, a policy can't remove an organization-wide deny rule. `allowedMcpServers` is an exception among lists: Claude Code takes the whole list from the highest-ranked policy that sets it. A single value also comes from the highest-ranked policy that sets it.